**Our database column takes short product titles only. If the schema states the length limit, will Claude's API hold to it?**

It won't. The Claude API doesn't enforce string lengths in structured outputs, and it doesn't enforce some nonstandard schema keywords either. A title can come back longer than your limit, so measure it in your own code before the insert and decide there whether to trim, reject or retry.

The gap covers both structured outputs features. JSON outputs (`output_config.format`) set the format of Claude's response, and strict tool use (`strict: true` on a tool) validates tool names and inputs against a schema. If the title arrives as a strict tool input instead, its length is still unenforced and needs the same check.